**Am I right that the HR summary from the employment-legal investigation skill leaves out the lawyer's analysis and the evidence citations?**

Yes. In the employment-legal plugin of Anthropic's claude-for-legal repository, the internal-investigation skill tells Claude to keep four kinds of material out of the summary written for HR: privilege analysis, credibility methodology, legal exposure assessment and attorney mental impressions.

It also says to omit entry IDs, which are the identifiers of items in the investigation log, along with document citations. Those references stay in the investigation memo. What HR does receive is the factual account, the finding on each allegation and the recommended action.